**True or false: five claims about Claude's parallel tool calls**

Parallel tool use means that Claude places several `tool_use` blocks in one response, and the application answers each one with a `tool_result` block.

1. *"Every batch may be run concurrently."* False. The computer use and browser use tools require sequential execution that stops on the first failure, with `is_error: true` returned for any call left unrun. For other tools the order is the developer's decision.

2. *"If a concurrent call fails because its prerequisite was unfinished, the real error should go back to Claude."* True. Return a `tool_result` with `is_error: true` and the natural error message. Claude reissues the call on the following turn.

3. *"With async tools, all result blocks of a call must fit in one message."* False. Async tools are an optional feature for slow custom tools. Only the first `tool_result` block of each call has to join the other results in the single user message; a running call's later blocks belong in later messages.

4. *"Parallel tool use has to be enabled, and it can be disabled everywhere."* False on both counts. It is the default in the Messages API, where `disable_parallel_tool_use: true` inside `tool_choice` turns it off. In Managed Agents, where its status is beta, it is always on.

5. *"An agent on Microsoft Foundry can use parallel tool calls."* True. The feature is available for all models through the Messages API on Microsoft Foundry, and equally on Amazon Bedrock, Amazon Bedrock (bedrock-runtime) and Claude Models on Google Cloud (Google managed).